**First week on Claude Platform on AWS. I'd like to use a plain API key from a small script. What goes in the policy?**

Two things: permission to authenticate with the key, and permission for each call the script makes. `aws-external-anthropic:CallWithBearerToken` lets a principal authenticate with an API key (a bearer token) instead of AWS SigV4. It sits at the authentication layer and maps to no route, so on its own it authorizes no API call. Grant it next to the route-mapped actions the key holder should perform. For a script that sends `POST /v1/messages`, the action list looks like this:

```json
"Action": [
  "aws-external-anthropic:CallWithBearerToken",
  "aws-external-anthropic:CreateInference"
]
```

If the script later counts tokens too, add `CountTokens` for `POST /v1/messages/count_tokens`.